So that it is seen at Gate 3, the reason an adapted prior model was abandoned for a quote line goes in as the first entry of `questions_for_estimator`, on an estimate marked `geometry_path: C2`, `origin: built_from_drawing` and `base_model_ref: null`. The triggers are a prior model that is missing or unopenable, unresolved unsaved changes, a drawing change outside the driving parameters, a failed regeneration, or a read-back that disagrees with the drawing. Lacking Fusion entirely is a separate case, ending in a hand-entered feature list or no design step. This is the C2 fallback for `rfq-to-quote` path B in Claude for Manufacturing.